A statistics teacher reading Anthropic's results paused at the phrase "attacks that reached the model" and asked why an attack would ever fail to arrive. In the prompt injection evaluation Anthropic reported for Claude in Chrome on August 26, 2026, "reach" means being seen by the model. Not all attacks are seen, because in some cases the actions Claude takes result in it never encountering the malicious instructions hidden in the content. The count of attacks seen can therefore differ between models. Claude Opus 4.5 is the case Anthropic pointed out: its behavior resulted in a lower number of attacks reaching it, but it still had the highest percentage of successful attacks.